At 144 columns or wider, a terminal running Claude Code in fullscreen rendering gets a view of file changes beside the conversation without asking, once Claude begins editing. Your own actions change that behavior across sessions. Running `/diff` to open the view makes future sessions bring it up when Claude edits a file, provided the terminal is wide enough to fit it. Closing it stops it from returning, now or in later sessions, until the next `/diff`. These rules govern the diff panel, available from v2.1.287.